A data governance officer is filling in an inventory of where records live. For a proposed in-house agent deployment, she has two blanks: where the log of each agent run is kept, and whether her organization's existing retention arrangement with Anthropic still holds.

For self-hosted Claude Managed Agents, which Anthropic announced in private beta on November 12, 2026, session history is stored in the customer's own database. The customer operates that database along with the Managed Agents server.

The second blank concerns zero data retention (ZDR). If the organization has ZDR in place with Anthropic, it applies to the requests sent to Claude in the same way as any other Messages API call. The statement is conditional on ZDR already being in place, so she should confirm that her organization has it before recording it in the inventory.